`sha256sum --check --status` lets a Claude Code SessionStart install script, `scripts/install_pkgs.sh`, skip `npm install` when its inputs haven't changed:

```bash
hashes=node_modules/.install_pkgs.sha256

if ! sha256sum --check --status "$hashes" 2>/dev/null; then
  rm -f "$hashes"
  if npm install; then
    sha256sum scripts/install_pkgs.sh package.json package-lock.json > "$hashes" || rm -f "$hashes"
  fi
fi
```

Old hashes are deleted first, so a failed install retries next time, and new ones are saved only on success. If the hash file is missing in a cloud session, ask Claude to run `npm install` and report the error. Add other inputs, such as a workspace's `package.json`, an `.npmrc`, or `postinstall` inputs, to the saving command; otherwise old packages remain after those files change.